Before handwritten lecture content can become a typeset chapter, the instructor has to supply the material it comes from. Photos of handwritten notes or equations serve this purpose, and so do any relevant course materials that already exist. A JPEG of the notes and a PDF of the class syllabus are one such pair. These uploads are the required context that Claude needs in order to create custom course materials.